**The session lands on the server instead of inside the container**

Sofia's toolchain lives in a container on a shared build server, and the container publishes no SSH port. Her `~/.ssh/config` entry uses `RemoteCommand` to enter the container, so a terminal login puts her inside it. When she opens an SSH session in Claude Desktop with that entry, Claude Code can't find her compiler.

With an entry that enters a container through `RemoteCommand`, a Claude Desktop session runs on the machine that `ssh` logs in to, not in the container. To run inside a container with no published SSH port, Sofia should connect with a `ProxyCommand`:

```text
Host devbox-container
  User dev
  ProxyCommand ssh build.example.com docker exec -i devbox /usr/sbin/sshd -i
```

She substitutes her own container, user, and machine names. The container needs the OpenSSH server, and the `build.example.com` entry must not set `RemoteCommand` or `RequestTTY`.